**Industry Analysis in Anthropic's initiating-coverage skill**

Anthropic's financial-services repository on GitHub (anthropics/financial-services) includes an equity-research plugin, and that plugin contains a skill named initiating-coverage. Task 1 of the skill is Company Research, in which Claude studies a company's business, management, competitive position, industry and risks. The fifth step of that task, Industry Analysis, is divided into four parts: defining the industry, sizing the market, researching growth drivers, and understanding industry structure.

Definition comes first. Claude records the industry classification (NAICS/SIC), sets out the industry's scope and boundaries, and notes related or adjacent industries.

Sizing follows, and it calls for four figures. Three are measures of the market: the total addressable market (TAM), the serviceable addressable market (SAM), and the serviceable obtainable market (SOM). The fourth is the current penetration rate.

The third part turns from size to growth. It asks for the market's historical growth rate and for its projected growth rate over the next 3-5 years. Alongside those rates, Claude identifies the key trends that are accelerating or decelerating growth and the technology changes that are affecting the industry.

Structure is the last part, and it has five items. Claude assesses whether the industry is fragmented or consolidated, what barriers to entry exist, how much power suppliers and buyers hold, what threat substitutes pose, and what the regulatory environment is.